**Weekly slides for the growth meeting**

A growth meeting can work from slides that Claude prepares each week. Claude sets last week's email, paid and organic numbers from HubSpot and Amplitude against the previous week's, following metric-definitions.md in Drive's Marketing folder. Each figure is labeled with its report, the slides state what the data can't explain, and the instructions forbid posting or sending anything. Someone still verifies the figures before presenting. This setup is the example scheduled task (a recurring Claude job) named Monday channel readout, set for every Monday at 8:00 AM.